**Q: My coworker sent me her MCP server config, and our repo has another one checked in. I'd like to poke at those servers in the MCP Inspector without ending up with a modified file. Which flag?**

Use `--config`. It is the right choice whenever you point the MCP Inspector at a config file you didn't write, whether it came from a coworker, belongs to a client application, or sits in a repo. `--config` guarantees the Inspector will not touch the file.

```bash
mcp-inspector --config ./coworker-mcp.json
```

Avoid `--catalog` here. That flag names the Inspector's own writable server list, which is editable in the web UI and meant for your personal working set of servers.